# If-then rules for routing a request for "Claude on AWS"

An internal platform desk can sort incoming requests with the rules below. They assume the requester has stated any existing requirements.

**If the request is for the Claude chat product,** it is not an API request. Claude Enterprise procured through AWS Marketplace is a claude.ai plan, managed at claude.ai. Instructions written for Claude Platform on AWS do not transfer to it, because its account and migration behavior differ.

**If AWS must operate the service, FedRAMP High is required, or AWS must be the sole data processor,** route to Claude in Amazon Bedrock. Some organizations in regulated industries have the latter two requirements. Bedrock runs entirely on infrastructure that AWS controls, with AWS as the operating party, whereas Anthropic operates Claude Platform on AWS.

**If the request is for Claude Platform on AWS and asks what retention applies,** answer that it follows the same data retention policy as the first-party Claude API.

**If the workload needs Zero Data Retention (ZDR) on Claude Platform on AWS,** contact the Anthropic account representative, who enables ZDR for the organization on request. Then check the model, since the arrangement might not extend to all of them.

**If that model is a Covered Model, such as Claude Opus 5.6,** expect a 30-day data retention requirement unless the organization qualifies to use Covered Models under ZDR. Ask the account representative whether it qualifies.

**If the organization does not qualify,** leave the ZDR workload on a model without the 30-day requirement, or review the other ways to use a Covered Model.